Suppose a member of a Claude organization uploaded a report to a chat and later exports their data. The result contains their own chats but not the contents of that uploaded report, and it holds no other user's chats. That is the scope of the personal export enabled by the organization setting "Allow members to export their own data."